# Design note: administering reply behavior across many channels in Claude Tag

**Context.** An organization uses Claude Tag (Claude in Slack) in many channels. It wants most of them mention-only and one intake channel where new posts become tasks.

**The setting.** **How Claude participates** controls when Claude replies in a channel. Its options are **Only when @-mentioned**, **Respond automatically** (the default), **Always awake**, and **Start a thread session for every top-level message**.

**Constraint: the setting is per channel.** Each channel keeps its own copy, with no workspace or organization version, so **Only when @-mentioned** must be selected in every target channel. DMs fall outside the setting, and a single thread is quieted by asking Claude in that thread.

**Intake channel.** Use **Start a thread session for every top-level message**. Claude then starts a working session, its mode for investigation, tools or longer exchanges, under a workspace member's new top-level message whether or not Claude is tagged. Some messages don't start one.

**Where changes can come from.** Three places write to the same setting: a request to Claude in the channel, the **Respond automatically** toggle on the Configure page (linked as **Configure** in any Claude reply's footer, then **Save**), and, for Owners and Claude Tag admins, **Organization settings > Claude Tag**, **Channels** tab, then the channel's **General** tab.

**Locking the choices.** An Owner or Claude Tag admin can set **Channel member edits** to **Block** for a channel, a workspace, or all of Slack. Claude then refuses Slack requests to change the setting from anyone, and channel members lose the Configure page route. Admin settings stay open to Owners and Claude Tag admins, and channel managers keep the Configure page for their assigned channels.